`clear_tool_results_above_tokens` is a setting in `commerce_common/config.py` of anthropics/commerce-agents, intended for deployments whose sessions run long. It is 0 by default because the feature is in beta. Past the given number of input tokens, the API clears the oldest tool results from its own copy of the conversation, server-side, so the stored history and its thinking blocks are untouched. Each clearing re-reads the messages after the cleared results rather than taking them from cache, and the commerce-prompt-caching skill says the trigger therefore belongs near the API's 100,000 default.